Project analytics, documentation and session recordings from Microsoft Clarity are the three things that one Claude marketplace plugin says it opens to AI systems. Its listing presents it as an extension that integrates those systems with Microsoft Clarity and labels it an MCP server for that service. The plugin shares its name with the service it connects to, so it appears in the marketplace simply as Microsoft Clarity.